# How to read Claude Code Review's finding counts with the GitHub CLI

Code Review is the managed service that a Claude organization turns on for chosen GitHub repositories. Each review produces a check run named `Claude Code Review`, and your own CI can read finding counts from it to gate a merge or post a summary.

**1. Get the check run's ID.** List the check runs on the pull request's head commit, substituting your owner, repository name and commit SHA:

```bash
gh api repos/OWNER/REPO/commits/<commit-sha>/check-runs --jq '.check_runs[] | {id, name}'
```

Take the `id` next to `Claude Code Review`. When a commit has had several such runs, for example after someone clicked **Re-run**, GitHub returns just the newest one.

**2. Extract the counts.** The check run's Details text is stored in `output.text`. Its first line, called the severity line, is an HTML comment that wraps JSON:

```text
<!-- code-review-severity: {"nit":1,"normal":2,"pre_existing":0} -->
```

This command pulls the JSON out:

```bash
gh api repos/OWNER/REPO/check-runs/CHECK_RUN_ID --jq '
  (.output.text | split("\n") | first
 | scan("^<!-- code-review-severity: (.*) -->$")[0] | fromjson)?
  // error("no severity line")'
```

The output lists its keys alphabetically: `{"nit": 1, "normal": 2, "pre_existing": 0}`. For the Important count alone, insert `| .normal` just before the final single quote.

**3. Interpret them.** Important findings, the bugs that should be fixed before merging, are counted under `normal`. Minor issues fall under `nit`, and bugs that were in the codebase before the pull request fall under `pre_existing`. The example above has two Important findings, so a job that gates the merge should fail.

**4. Handle a missing line.** Without a severity line, the command exits non-zero and prints an error containing `no severity line`. That means no verdict is available. It does not mean that the review found nothing.